**Why can't I read the advice from my Claude advisor?**

*I set `claude-opus-5-6` as the advisor and the result is unreadable. Bug? And am I even looking in the right place?*

It isn't a bug. In the Claude API advisor tool (beta), the advisor model's guidance arrives in an `advisor_tool_result` block in the response's `content` (`Content` in C# and Go). A `claude-opus-5-6` advisor returns encrypted advice: the executor, the model doing your task, can read it, but your application can't. To read the advice yourself, use `claude-opus-4-8` as the advisor. The tool entry in a Python SDK request becomes:

```python
{"type": "advisor_20260301", "name": "advisor", "model": "claude-opus-4-8"}
```

The advisor must still form a valid pair with your executor model.